**Zero data retention and how message threads are stored**

Zero data retention (ZDR) does not cover message threads, the beta Claude Messages API feature that keeps a conversation on the server between turns. This holds even though the API keeps a thread only in memory, encrypts it under a server-managed key, and never writes it to durable storage. The ineligibility is limited to threads: using them does not affect use of other features that are ZDR eligible.